**Hooks, monitors, language servers, settings and workflows**

Adding a hook to a Plugin, including one that posts to a URL, changes how the Plugins API classifies the version. So does declaring a monitor, a language server or settings, or placing any file in a root-level `workflows/` folder, which is treated as a Claude Code workflow. Unless an MCP server, CLI or equivalent already makes the version `remote`, each of these sets its `reach` to `privileged`. The Plugins API works only for Claude Enterprise organizations, not Claude Console or HIPAA-readiness ones.